Reply mode, set on a Claude Tag channel as `reply_mode`, survives being omitted from a Terraform configuration: the channel keeps the value it already has. This sets it apart from `enabled`, `instructions`, `model`, `environment_id`, and `guest_policy`, which the Anthropic Terraform provider clears when you leave them out of `settings`. Claude Tag's API is a beta available to Claude Enterprise organizations only.